**Why Claude thinks before it answers**

Claude models, including Claude Opus 5.6 (`claude-opus-5-6`), produce a response one token at a time. A token is a word or a piece of a word. When a model answers with no preparatory step, its opening words are already part of the answer, so it has nowhere to try out an idea or notice an error before committing to it.

Thinking is the Claude Platform feature that supplies this missing space. It works much like the scratch paper a person uses before writing a final solution. While thinking, Claude restates the problem, tries approaches, checks what they produce, and abandons any path that fails. It then writes the answer from that work, which stays separate from the answer itself. Tasks made of several steps benefit the most, and debugging, analysis, and agent work are typical cases.

The feature has a clear limit. Thinking gives Claude no new facts. Claude Opus 5.6 still draws on three things when it thinks: the prompt, any tool results, and its training.

Claude determines how much thinking a request needs, and two terms describe how that plays out:

- **Adaptive thinking** means that the amount of thinking fits the request. A question with a one-fact answer gets little thinking or none, while a tricky bug gets a long stretch of it.
- **Interleaved thinking** applies when Claude uses tools. Claude can think again after each tool result comes back.

As an illustration, a developer who asks Claude Opus 5.6 with adaptive thinking for a single fact can expect little or no reasoning. The same developer who supplies a hard bug and a set of tools can expect lengthy reasoning, possibly resumed after each result.